While debugging her Zoom sign-in flow, Lucia clicks "Allow", pauses at a breakpoint, takes a ten-minute call, and resumes. Zoom answers with error 4733 "Invalid authorization code". The partner-built Zoom plugin's token-lifecycle guide explains why. When a user clicks "Allow", Zoom issues an authorization code, a temporary value that the app exchanges for an access token and a refresh token. That code expires after 5 minutes. If the exchange does not happen within that window, Zoom returns 4733 and the user must re-authorize, so Lucia has to start the approval again and get a new code. The guide advises exchanging the code immediately on receiving it, which keeps the exchange well inside the 5-minute limit.